**Q: Claude Code said `Turned off <rule> for now, but couldn't delete it from the settings file`. The rule is off, so I'm done, right?**

Not quite. The message reports two outcomes: Claude Code switched the rule off for now, and its attempt to delete the rule from the settings file failed. The rule is still written in that file. To finish the job, find the settings file that lists the rule named in the message, open it, and remove that rule yourself.